Rafael's team on Bitbucket merges feature work into `develop`, not into the repository's default branch. He wants Claude to get his pull request ready against the right target.

Claude Code's `/ship` and `/steward` commands take a remote and branch as an argument that names the base branch, the branch the pull request merges into. This argument is for GitLab, Bitbucket, and Azure DevOps, which need Claude Code v2.1.348 or later. Rafael types:

```
/ship origin/develop
```

Any other remote and branch can take the place of `origin/develop`. He has to type the command from a branch other than the default branch, so he checks out his feature branch first. If the watch (Claude's ongoing work on the pull request) ends, he restarts it with `/steward origin/develop`, naming the base branch again.